Multiagent orchestration is a conditional option in a Claude Managed Agents (beta) migration. It can stand in for Claude API calls from a `limited` sandbox that pass work between agents, provided two things are true. The agents must be able to run in the session's organization, which is the organization that runs the session. They must also be able to share one sandbox safely, along with its files and vault credentials. If either condition fails, choose a different replacement, such as a custom tool or calls from your own servers.